When an API key used by an agent has to change, running sessions get the new value on their very next call. The developer only needs to update the key where it is stored, which in Claude Managed Agents is the vault that holds environment variables and credentials for agents.